**In Go, some threads come back with `WorkflowRunID` as an empty string. Bug?**

That is expected. In Claude Managed Agents (beta), only threads that belong to a workflow run (one execution of an agent-written program that runs many agents) carry a run's ID. Such a thread has the run's `workflow_run_id`, and so does the `session.thread_created` event that announces it.

All other threads, and their `session.thread_created` events, have `workflow_run_id` set to `null`. The Go SDK names the field `WorkflowRunID` and represents `null` as `""`; the Python SDK gives `None`. An empty value therefore tells you that the thread isn't part of a run, and a `wrun_…` value tells you which run to group it under.